A postdoc in a small immunology lab spends her mornings jumping between paper searches, sequencing analysis and lists of candidate proteins for a new project. She wants Claude to work with the research tools she already depends on, and she asks whether anything is built for that.

Anthropic's Bio-Research plugin is meant for her situation. It lives in the GitHub repository anthropics/knowledge-work-plugins and is aimed at life science researchers. The plugin connects Claude to preclinical research tools and databases for literature search, genomics analysis and target prioritization, with the stated goal of accelerating early-stage life sciences R&D.

She has two ways to use it: with Claude Cowork, or installed directly in Claude Code. The install command is:

```bash
/install anthropics/knowledge-work-plugins bio-research
```